As the reference material behind a Claude support chatbot grows, including everything in the prompt can stop working well. The bill can rise, answers can take longer, and requests can run up against the limits of the context window. This applies when the static and dynamic context together is large. Retrieval Augmented Generation (RAG) is the technique that can improve performance and efficiency under those conditions.